**I assumed the signature is the first thing to verify on an Access Transparency log checkpoint. Is there something earlier?**

There is: the origin line. A checkpoint is the signed statement that commits to the entries of the transparency log (beta), and its first line names the log it belongs to. Before touching signatures, compare that line byte for byte with the origin you built from your own organization UUID, `axt.anthropic.com/<your organization UUID>`.

For the organization `25f6429a-3293-49bf-afed-cb312911554b`, the first line must be exactly:

```text
axt.anthropic.com/25f6429a-3293-49bf-afed-cb312911554b
```

Any difference means you reject the checkpoint immediately and do nothing else with it. Signature verification follows only after the origin matches.